**Q: In the Claude API task-time equation, "everything else" sounds like a rounding error. What's really in it?**

The equation is task time = calls × time to first token + output tokens ÷ output speed + everything else, and that last term covers whatever happens outside the model. It includes:

- tool execution
- the network
- queues
- a compaction
- a rate-limit retry
- the application's own processing

All of these add to the wall-clock time your users sit through, so don't assume the term is small until you have timed it. Spending less time outside the model is one of the five ways to shorten a task, alongside fewer calls, a shorter time to first token, fewer output tokens and faster output.